An event-registration bot fills in web forms for conference organizers. When a click on a field fails, the bot keeps going and types the attendee's name into the wrong place.

Claude Platform's browser use tool (`browser_toolset_20260801`) has a halt rule for batch actions, meaning turns with several browser calls. Claude planned the later calls assuming the earlier ones succeeded, so the application's executor stops at the first failure. The failed call's result gets `is_error: true` and the developer's own error text. Every later call is skipped but still answered, with `is_error: true` and this exact text, shown here in Python:

```python
NOT_EXECUTED = "Not executed: an earlier action in this turn failed."
result = {
    "type": "tool_result",
    "tool_use_id": block.id,
    "toolset_name": "browser",
    "content": NOT_EXECUTED,
    "is_error": True,
}
```

The computer use tool's batch contract otherwise carries over, with two exceptions: the halt text and what a successful result's `content` holds.